What address should Claude be given for a server that only has an internal IP? A developer at a podcast network hits this question after linking the company's private episode archive and style-guide tools to Claude Platform.

With an MCP tunnel, a research preview on the Claude API, every Model Context Protocol (MCP) server that is exposed gets a hostname under the tunnel domain. A documentation server, for example, could be:

```
docs.<your-tunnel-domain>
```

The episode archive would have a hostname of its own under the same domain, and the tunnel's proxy uses the hostname to route each request to the matching server.

There are two places to use these hostnames. For Claude Managed Agents, the developer attaches them to an agent in the Claude Console. For the Messages API, he passes them through the MCP connector.